Amara is testing a plugin that talks to a ticket tracker and a chat tool. Both tools are replaced by stand-ins during tests, and she assumes each stand-in gets its own allowance of calls and that recorded answers are free.

Neither assumption holds in Claude Code's `claude plugin eval`. Runs use mocks in place of a plugin's real MCP servers by default, and every `type: agent` mock in a run draws on one shared call budget. The budget is four times the case's `max_turns`, which is 40 calls at the default of 10 turns. Calls answered from `.replay/` recordings count toward it too.

Amara doesn't have to calculate the figure, because the case's `mock budget` progress line prints it. A call past the budget aborts the run with score 0, so she raises `max_turns` in the case if her two mocks together need more.